**Bypass permissions mode in Claude Code 2.1.326**

Bypass permissions mode in Claude Code does not let every call through without a question. Version 2.1.326 (November 16, 2026) changed some tool calls in this mode to ask for approval, or to be denied where no one can be asked. The PowerShell tool was changed in the same release to ask about some more commands even in bypass permissions mode, and to refuse some of them.